**Q: Trying to trace the data flow for Claude's web fetch. Where does the page content go, and who else sees the request?**

Two parties matter beyond your application. The Claude API fetches the page, and the fetched web content is returned to you in the API response. The website's publisher is the other party: it might retain request data, such as the URLs that were fetched and request metadata, according to its own policies.

That second point holds even though web fetch is eligible for Zero Data Retention (ZDR). The eligibility has its own conditions as well. Restrictions apply to Covered Models, and `web_fetch_20260209` and later versions are not eligible for Legacy ZDR or EFS ZDR by default because they use dynamic filtering.